**Q: I keep seeing a "pre-meeting" skill mentioned for Claude's financial advisor plugin. What does it actually produce?**

The `pre-meeting` skill belongs to Claude for Financial Advisors, Anthropic's plugin for Claude Cowork, published in the GitHub repository anthropics/claude-for-financial-advisors. It prepares a prep document for a client review meeting, including an agenda, talking points and action items. The review can cover any timeframe the advisor needs: quarterly, annual or ad hoc. The skill states its goal as a document an advisor can read in 10 minutes and walk into the meeting confident. The plugin describes itself as educational and operational support for advisors, not investment, legal or tax advice, and as a reference implementation that is not actively maintained or monitored.